**Questions and answers for a university adopting Claude**

*Our courses run in Canvas. Which Claude offering integrates with it?*
Claude for Education does. It is one of Anthropic's industry solutions, and it includes Canvas LTI integration. It also comes with FERPA-compliant data controls, an admin deployment guide and FAQs for end users.

*The biology department uses Benchling and PubMed. Are those connectors part of the same offering?*
They are listed under a different solution, Claude for Life Sciences. A connector links Claude to an outside tool or data source, and the Life Sciences set covers Benchling, PubMed, BioRender, Synapse.org, 10x Genomics and Scholar Gateway.

*A lab asked about 10x Genomics and a lecturer asked about Canvas. Where should each be sent?*
Send the lab to Claude for Life Sciences, which has the 10x Genomics connector. Send the lecturer to Claude for Education, which has the Canvas LTI integration.

*Which solution offers FERPA-compliant data controls?*
Those controls are part of Claude for Education.

*How does Anthropic's Data Processing Addendum relate to the contract terms?*
The Data Processing Addendum, abbreviated DPA, is automatically incorporated into Anthropic's Commercial Terms of Service. Anyone reviewing the Commercial Terms of Service should read the DPA as part of them.

*Does someone have to add the DPA to the Commercial Terms of Service?*
No. The incorporation is automatic.